Marisol builds live tutoring rooms on a Linux server with Zoom's video tools. The rooms stopped working this morning, and she wants a short list of things to rule out before she spends hours tracing code.

The Video SDK Linux 5-Minute Preflight Runbook is written for that moment. Its opening instruction is "Use this before deep debugging." The file belongs to the partner-built Zoom plugin for Claude, which is kept in Anthropic's knowledge-work-plugins repository on GitHub:

```
partner-built/zoom-plugin/skills/video-sdk/linux/RUNBOOK.md
```

Marisol also wonders whether the skill depends on this file. The runbook describes itself as "an operational convention (recommended), not a required skill file." The entrypoint of the skill is `SKILL.md`. She can treat the runbook as a recommended first pass over her Zoom Video SDK integration and begin deep debugging afterward if the problem remains.